**Debugging OAuth redirects and API calls in a local Zoom App**

When an OAuth redirect or an API call fails during local Zoom App development, the developer can look at every HTTP request that reached the tunnel, read the request and response headers and bodies, and replay the ones that failed. These abilities come from ngrok's request inspector, a local web UI. The Zoom plugin's Debugging Guide describes the tool as invaluable for those two kinds of debugging.